Why does the results collector in a race-timing product keep encountering the raw chip-scan file that it supplied itself? The developer expected only the finisher tables written by the Claude agent.

In Claude Managed Agents (beta), the session-scoped file list includes the files mounted into the session as well as the outputs. Java code using the Anthropic SDK should therefore check each entry's `downloadable()` value and pass over entries that are not downloadable:

```java
var page = client.beta().files().list(FileListParams.builder()
    .scopeId(session.id())
    .addBeta("managed-agents-2026-04-01")
    .build());
for (var entry : page.autoPager()) {
    if (!entry.downloadable().orElse(false)) continue;
    System.out.println(entry.id() + " " + entry.filename());
}
```

The `.orElse(false)` part treats an absent value as not downloadable, so such an entry is skipped too. The collector's download step goes below that guard line.